Ravi's contract-drafting chat raises Claude's reasoning allowance whenever a question looks hard. His prompt cache, which stores repeated prompt content for reuse, keeps missing at exactly those moments.

The allowance is `budget_tokens` in extended thinking (thinking type `"enabled"`). Changing it makes cached messages miss, and it can make cached tools and system prompts miss too. A conversation on Claude Sonnet 4.6, with a cache breakpoint in the first message, shows the effect:

| Request | Budget | Written to the cache | Read from the cache |
| --- | --- | --- | --- |
| 1 | 4,000 | 1,370 | 0 |
| 2 | 4,000 | 0 | 1,370 |
| 3 | 8,000 | 1,370 | 0 |

The second request kept the budget and read everything back. The third doubled it, read nothing, and wrote the content again. Ravi avoids these misses by holding `budget_tokens` constant through a conversation.